**Message Batches API in the Anthropic Python SDK**

The Message Batches API was added to the Anthropic Python SDK in version 0.36.0, released on 2024-10-08. The endpoint for deleting a message batch was not part of that first release. It was added about three months later, in version 0.43.0 on 2025-01-14, which completed the second of the two steps.